# Tutorial plan: a model picker driven by `/v1/models` in the Anthropic C# SDK

A model picker lets a user choose a Claude model and shows the options that the model supports. The Anthropic C# SDK can feed such a screen from `/v1/models` and from model capabilities, the part of the model data that describes supported features.

**Stage 1: build the list.** Version 12.54.0 (2026-10-07) added lifecycle stage fields and a matching filter to `/v1/models`, so the picker can show each model's stage and narrow the list by it. That release also added `line` to model objects.

**Stage 2: add tool toggles.** Web search and code execution support were added to model capabilities in 12.54.0. Base those two toggles on the capabilities of the selected model.

**Stage 3: add a thinking menu.** Fill it from the thinking types in model capabilities. That list gained `disabled` in 12.54.0 and `between_tools` in 12.58.0 (2026-10-15). The `between_tools` thinking type is older, dating from 12.51.0 (2026-09-28), but a menu driven by capabilities depends on the 12.58.0 addition.

**Stage 4: connect the remaining tools.** Inline tool definitions and MCP (Model Context Protocol) tool-list pinning (beta) came in 12.50.0 (2026-09-22). Typed tool calls for the computer and browser toolsets came in 12.54.0.

Stages 1, 2 and 4 work with version 12.54.0. The complete thinking menu in stage 3 calls for 12.58.0.